**`/resume auth` gave me an error in Claude Code, but `claude --resume auth` opened a list. Bug?**

That difference is expected when the name is ambiguous. The two commands agree on an exact match, which both resume directly, and they part ways when the name doesn't pin down a single session.

From the shell, `claude --resume <name>` opens the session picker, Claude Code's interactive list of saved conversations, with the name you typed already filled in as a search term so that you can choose among the results.

Inside a session, `/resume <name>` reports an error for an ambiguous name. To choose from the list there, run the command with no argument, which opens the picker:

```text
/resume
```